**Keeping an answer inside the attached files**

A history teacher attaches his lecture notes and asks Claude for quiz questions. He wants every question to come from what the class was taught, with no material pulled in from websites.

The control that matters is web search in Claude's + menu. When an answer should come only from the user's documents, web search should be turned off. If his + menu has no web search toggle, he tells Claude in the prompt instead: "Don't search the web. Use only the attached notes."

The starting state depends on his plan. Web search is on by default for Free, Pro, Max and Ultra plans. On Team and Enterprise plans it is off by default, and an admin can turn it on. A colleague on a Team plan who wants web results and finds search off needs an admin to enable it.